**Getting 429s from the Spend Limits API, though each endpoint sees under 60 calls a minute. Why?**

The limit isn't counted per endpoint. All eight endpoints of the Claude Enterprise Spend Limits API share one limit of 60 requests per minute for the whole organization, and requests beyond it return 429 Too Many Requests.

The eight are the four spend limit endpoints (list effective, get, set, delete) and the four increase request endpoints (list, get, approve, deny). A job making 40 list calls and another making 30 approvals in the same minute add up to 70, which exceeds the limit. Pace the combined traffic from all of your organization's scripts to stay within 60 per minute.